A site reliability engineer drafting uptime targets for a digital wallet wants a real example of how high a crypto company sets the bar, and why. Coinbase's target is 99.9999% availability, and it is stated as a commitment the company is working to achieve. In Anthropic's case study on Coinbase's use of Claude, Senior Engineering Manager Varsha Mahadevan tied the number to customers' money: "In our industry, it's essential that customers have uninterrupted access to their funds. We're committed to achieving 99.9999% availability for near-constant uptime and reliability." The case study presents the remark while explaining Coinbase's multi-cloud strategy with Claude, which it says addresses challenges in the volatile crypto market.